Renzo is a contractor who builds mobile apps and has used Claude Code on his own projects for months. A client adds him to its Claude organization so he can work on code kept on the client's self-managed GitHub server, but his session fails at startup with `Unable to get organization UUID`.

The fix is to sign in again with the right account. In Claude Code, Renzo runs:

```
/login
```

He then signs in with his account in the client's Team or Enterprise organization. The choice of account matters because support for GitHub Enterprise Server (GHES), which lets Claude Code work with repositories on a self-hosted GitHub instance instead of github.com, is limited to the Team and Enterprise plans. The error itself indicates that Claude Code could not read a claude.ai organization from the credentials it had.